Whether AI fluency patterns seen on Claude.ai also hold for software developers was only tentatively answered as of February 2026. Early analysis showed the two kinds of conversation to be consistent, but the developer platform serves a very different user base with very different functionality, so Anthropic said further substantial research was necessary. The platform in question was Claude Code, and the preliminary finding appeared in Anthropic's AI Fluency Index report.